Server-side fallback is available in two places: the Claude API and Claude Models on Google Cloud (Anthropic managed). Its status on each of them is beta, with the beta header `server-side-fallback-2026-07-01`. The feature has the API retry a refused request on another model inside the same call and return one response.